**Our identity provider doesn't do resource indicators as far as I can tell. I was going to have the MCP client leave `resource` off for that provider. Any problem with that?**

Yes, omitting it would break a requirement. The MCP authorization specification (version 2026-07-28) says clients MUST send the `resource` parameter whether or not the authorization server supports it. `resource` comes from RFC 8707, Resource Indicators for OAuth 2.0, and carries the canonical URI of the MCP server the token will be used with. Because the rule is unconditional, your client should not branch on the provider's capabilities: include the parameter in the authorization request and again in the token request.